**Managed MCP servers and `org-plugins` in Claude Desktop SSH remote sessions**

A managed MCP server in Claude Desktop stays on the device side during an SSH remote session: it runs on the user's device or is reached from there. The same holds for an MCP server that comes in a plugin in the `org-plugins` directory. Neither kind moves to the SSH host, even though the Claude Code engine for the session runs on that host.